**`bfs` and `ugrep` in native Claude Code builds**

`bfs` and `ugrep` are embedded search programs that took the place of the `Glob` and `Grep` tools in native Claude Code builds on macOS and Linux. The replacement came in Claude Code 2.1.117 (April 22, 2026), which made both available through the Bash tool. Searches ran faster and needed no separate tool round-trip. Windows builds and npm-installed builds were unchanged.